`created_at`, `archived_at` and `display_color` are read-only String attributes on each Workspace in the `items` list of the `anthropic_workspaces` data source, part of the Anthropic Terraform provider. `created_at` is an RFC 3339 datetime string for when the Workspace was created. `archived_at` uses the same format for when it was archived, and is `null` if the Workspace is not archived. `display_color` holds the hex color code that represents the Workspace in the Anthropic Console.